**Example `managed-settings.json` for `deniedModels`**

`managed-settings.json` is the Claude Code file that Anthropic's changelog uses to illustrate the `deniedModels` managed setting. In the example, `deniedModels` is highlighted and blocks the model `claude-opus-5-5`. The illustration accompanies the entry "Admins can block specific models in Claude Code", which explains that admins can block a model this way even when the `availableModels` setting allows it.